**Where the roles and paging information sit in the response**

Code that parses a Claude Enterprise organization's role listing from the Claude API needs three things: the roles themselves, a flag for remaining results, and a cursor to fetch them. The roles arrive as an array of RBACRole objects under `data`. The flag is the boolean `has_more`, and the cursor is `next_page`, whose type is string or null. Those three keys form the top level of the object returned by List RBAC Roles, `GET /v1/organizations/rbac_roles`, part of an API limited to Claude Enterprise.